`preamble-limiting: unresolved` is a flag used by the `/claim-chart` skill in Anthropic's claude-for-legal repository when Claude parses a patent claim. Claude is told to note whether the claim's preamble, its opening portion, is limiting, and to apply the flag unless the construction order resolves the point. The skill treats the matter as a question of claim construction and cites *Catalina Marketing Int'l, Inc. v. Coolsavings.com, Inc.*, 289 F.3d 801 (Fed. Cir. 2002).